A recipe app on Claude Opus 5.5 has two complaints. Quick ingredient swaps arrive slowly and cost too much, while week-long meal plans feel underconsidered. The developer tries turning reasoning off for the swaps and gets a 400 error, since Claude Opus 5.5 rejects `"disabled"` thinking.

Two separate controls exist in the Claude API. The `thinking` field decides whether Claude thinks in thinking blocks. Effort, set at `output_config.effort`, decides how much work goes into the entire response.

For the swaps, lower effort. That reduces cost and latency by scaling the whole response down, thinking included:

```json
{"output_config": {"effort": "low"}}
```

The meal plans need the opposite move. To get more frequent or deeper thinking, raise effort first, for example to `"high"`, and then steer the thinking from the prompt.